**Lab exercise: break an eval on purpose and predict the report**

Work on a copy of an eval made with `/claude-api build-eval` that has a baseline and one other variant (a changed version of the app) in a directory named `v1`. Use the claude-api skill's full builder, `build-report.mjs`. Introduce each fault alone, write down a prediction, rebuild, compare, and undo.

**Fault 1: rename `v1` to `experiment`.**
Expected: no error, but the header reads "1 variant". Directories with names other than `baseline` or `v<N>` are skipped silently. Restore the name and rebuild.

**Fault 2: remove that variant's `change.md` and `change.patch`.**
Expected: clicking its row in the Summary table opens an empty diff drawer, where a diff and a rationale should be.

**Fault 3: make the runner write `grade` as something other than a `{metric_id: number}` dict.**
Expected: declared metric columns in the Eval table show dashes. Built with `build-report-lite.mjs`, the same data gives a blank column, although in the lite report a blank can also come from every rep having a non-ok `status`.

**Fault 4: make the runner's trace writer emit the wrong format.**
Expected: the Transcripts tab degrades into one giant blob, missing turns, or literal `{"type": "tool_use", ...}` text. Healthy traces render a collapsible card for the system prompt, separate bubbles for user and assistant turns, and individual cards for tool calls and results.

**Follow-up question:** which fault can be tested without rendering a report? Fault 4. Running `build-report.mjs <flow> --check` performs the trace lint alone and skips rendering.